To look up one specific network rule of a Claude Tag Bundle, send a GET request to the path below on the Claude API, filling in the Bundle's identifier and the rule's identifier:

```
GET /v1/organizations/claude_tag/bundles/{bundle_id}/domains/{domain_id}
```

Such a rule is called a Bundle Domain, and this method is named Get Bundle Domain. It sits among the beta organization endpoints for Claude Tag, under `/v1/organizations/claude_tag`.